A grocery-delivery startup needs two S3 buckets for Claude data. An engineer pastes a Terraform listing from Anthropic's documentation into one folder and starts duplicating its blocks. That `customer-bucket-setup.tf` listing for Enterprise Frontier Safeguards (EFS) is for reading only: `o-xxxxxxxxxx` in it stands in for Anthropic's AWS organization ID.

The file to deploy is the one the Claude Console provides, applied exactly as it is. It requires:

- Terraform 1.5 or later.
- AWS provider 5.x or 6.x, within the range `>= 5.0, <= 6.75.0`.
- Credentials for the AWS account that will own the bucket.
- A directory that holds only that file, with one directory for each bucket.

For the startup that means two directories. The engineer should read every plan before applying it.